**Comparing the three 14:00 sessions at Code w/ Claude 2026 Tokyo**

Attendees of Code w/ Claude 2026 Tokyo had three sessions starting at 14:00 Japan Standard Time. They differed in venue, length and marked language.

| Session | Speaker | Venue | Time | Language marking |
|---|---|---|---|---|
| "Code less, query more with sub-agents and data" | Kenta Yamamoto, primeNumber Inc. | Founder stage | 14:00 – 14:30 | Presented in Japanese |
| "How I built a legal platform for 280 million people at the Claude Code Hackathon" | Ilham Firdausi Putra, Pasal.id | Builder stage | 14:00 – 14:30 | None |
| "Tool, skill, or subagent? Decomposing an agent that outgrew its prompt" | Karan Sampath, Anthropic | Workshop | 14:00 – 14:45 | None |

The last column reflects the event's language arrangement. English was the primary language of the sessions, and the agenda marked those delivered in Japanese. Live simultaneous interpretation ran in both directions for the whole event, so a listener who knew only English could follow Yamamoto's talk and a listener who knew only Japanese could follow an English one. Office hours, which attendees signed up for in advance, were held in English.

Putra's Builder stage talk was an account of a hackathon project. According to its description, one developer working alone with Claude Code produced a national legal platform in a single week at the Claude Code Hackathon, intended for 280 million Indonesians.